A team on Claude Models on Google Cloud (Anthropic managed) that wants agent tools to run in its own sandbox has to build the worker itself and have it call the Environments Work endpoints. Besides Google Cloud, the same capability is offered on Claude Platform on AWS and on the Claude API. Availability is beta on all three. The capability is called self-hosted sandboxes, part of Claude Managed Agents, and it falls under the beta header `managed-agents-2026-04-01`.